**Company policy routes all our model calls through Amazon Bedrock. Would self-hosted sandboxes in Claude Managed Agents let me do that?**

They wouldn't. With self-hosted sandboxes, Anthropic still runs the service and the model, and only tool execution moves to your infrastructure. That option fits when running tools on your side is all you need.

Your case calls for self-hosted Managed Agents, where you host the service (the API, agent loop, and storage) along with the sandboxes. Either of two needs justifies it:

- Model calls must go to Amazon Bedrock, Claude Models on Google Cloud (Google managed), Microsoft Foundry, or your own model gateway.
- You must store agents, sessions, and session history on your own infrastructure.

Access is requested through your Anthropic account team, and some features exist only on the hosted service.